# Worked example: Example Co brings a bucket, then considers a key

A platform company on Claude Platform is onboarding Example Co to Enterprise Frontier Safeguards (EFS, in beta). Example Co has an approved user profile and holds its own Amazon S3 bucket, which the platform registers with the Python SDK:

```python
client = anthropic.Anthropic()

storage = client.beta.organization.external_storage.create(
    display_name="Example Co retention",
    user_profile_id="uprof_011CZkZCu8hGbp5mYRQgUmz9",
    provider_config={
        "type": "aws",
        "account_id": "444455556666",
        "bucket_name": "exampleco-claude-retention",
        "region": "us-east-1",
    },
)
```

Example Co then asks whether it must supply an encryption key as well. It doesn't have to, since a customer key is optional. The platform explains two points. This key would be separate from the bucket's key, and its protection would apply only to data written after it takes effect. Example Co decides to create one in AWS KMS.

The platform has two Anthropic organizations: an internal one, and one that carries customers' traffic. For the key instructions it takes the UUID of the second from the Claude Console's organization settings page, without `org_` in front.

Ahead of creating the linked workspace, the platform's Organization Admin reads what EFS changes and its rule against protected health information. The admin notes that Access Transparency will turn on for the workspace and can't be turned off again. Another lasting effect concerns the bucket: from its first successful attach, `exampleco-claude-retention` is tied to the platform's Anthropic organization. A Google Cloud Storage bucket would be tied in the same way.